In January 2027, a developer of greenhouse irrigation software looks for a chat about valve timing from the previous November. Search on Claude Enterprise finds this month's chats but misses that one. Her company added its own encryption key in October 2026.

Those dates fall inside a known window. If an organization added its customer-managed encryption key (CMEK) before December 10, 2026, content added between key setup and December 10, 2026 might be missing from search until it's next updated. Her November chat was added after the key setup and before the cutoff.

The gap lasts until the content's next update, so updating the chat or project file is the step to take. This window doesn't apply to organizations that added their key on or after December 10, 2026. For any organization, content added on the day the key is added might be missing in the same way.